`main()` in the Zoom plugin's Windows Video SDK example begins with `CoInitialize(NULL)`, because COM is required for some SDK features. It then loads `config.json`, initializes the SDK, joins the session, runs the Windows message loop, and finishes with `Cleanup()` and `CoUninitialize()`. The config has four keys, two with defaults: `password` falls back to an empty string and `user_name` to "Bot".

```cpp
std::string jwt = config["jwt"].asString();
std::string sessionName = config["session_name"].asString();
std::string password = config.get("password", "").asString();
std::string userName = config.get("user_name", "Bot").asString();
```